**Stopping third-party credential scripts across a fleet**

Grace administers developer laptops and doesn't want outside plugin catalogs running their own scripts to fetch download credentials. Her company's catalog depends on such a script and has to keep working.

Claude Code's managed settings cover both needs. The scripts are `headersHelper` commands, which print the HTTP headers used for plugin archive downloads. Setting `disableCommandPluginSources` to `true` blocks them:

```json
{"disableCommandPluginSources": true}
```

A second setting, `allowManagedHooksOnly`, blocks them too, unless `disableCommandPluginSources` is explicitly `false`. An administrator who uses `allowManagedHooksOnly` and still wants these commands to run must therefore write that `false` out; leaving the setting unset keeps the block.

Under either block, Claude Code still runs the command for a marketplace that managed settings themselves declare. Grace declares the company marketplace in managed settings, and its command keeps running.